# Decision guide: where do gateway settings go on each Claude Code surface?

Your team has given you the base URL and a credential for its LLM gateway, the proxy it runs between Claude Code and the model provider. Where you enter them depends on how you run Claude Code.

**Working in the VS Code extension?** Use your VS Code user settings. Run **Preferences: Open User Settings (JSON)** and list the variables as name/value objects under `claudeCode.environmentVariables`. The change takes effect after you run **Developer: Reload Window** from the Command Palette.

```json
{
  "claudeCode.environmentVariables": [
    { "name": "ANTHROPIC_BASE_URL", "value": "https://llm-gateway.example.com" },
    { "name": "ANTHROPIC_AUTH_TOKEN", "value": "sk-gateway-key" }
  ]
}
```

**Working in the Claude desktop app?** Its routing lives in the third-party inference configuration. When the organization hasn't deployed one, choose **Help > Troubleshooting > Enable Developer Mode**, wait for the restart that adds the **Developer** menu, and open **Developer > Configure Third-Party Inference** to supply the base URL, credential, and other fields.

**Running Claude Code GitHub Actions?** Put the base URL and credential in an `env` block on the action's step. The action reads three variables from its environment: `ANTHROPIC_BASE_URL`, `ANTHROPIC_API_KEY`, and `ANTHROPIC_CUSTOM_HEADERS`.

**Building with the Agent SDK?** No gateway option exists in TypeScript or Python. The SDK passes environment variables to the Claude Code process it starts, so set `ANTHROPIC_BASE_URL` and a credential such as `ANTHROPIC_AUTH_TOKEN` in the inherited environment or in the `env` option.

**Using cloud sessions or Claude Tag?** These two fall outside a gateway deployment. An organization that wants cloud sessions off can do that through Admin console controls.